Three questions land on the lead developer of a travel-itinerary app before a budget meeting: which team's workspace costs the most, which keys top this month's bill, and whether activity spikes at certain hours. So far she has been answering with screenshots.

The Usage and Cost Analytics API (in beta) answers all three from code.

* **Attribution:** cost and token usage break down by workspace, API key, model, service tier, or the user or service account behind each request.
* **Ranking:** results can be ranked by tokens, requests or cost, which surfaces the keys that spend the most.
* **Time series:** results split into daily, hourly or per-minute buckets with `time_bucket_width` set to `1d`, `1h` or `1m`.

Her company is a Claude Console organization, so the data is similar to what the Usage and Cost pages of the Claude Console show, now available for dashboards and finance reports.